**My logging reads `response.usage.output_tokens` already. Do I have to estimate the thinking count myself in the Claude Python SDK?**

No estimate is needed, because the Messages API response reports it. The thinking count is nested one level down, at `response.usage.output_tokens_details.thinking_tokens`, while the output count stays where you found it, at `response.usage.output_tokens`.

Anthropic's example for comparing effort levels doesn't assume that the details object is present. It reads the object first and falls back to zero when it is missing. Here `response` is the value returned by `client.messages.create`:

```python
details = response.usage.output_tokens_details
thinking = details.thinking_tokens if details else 0
output = response.usage.output_tokens
```

Copy that guard into your logger so that a response without details records 0 thinking tokens.